**Q: How does double-clicking work in the browser toolset of the Claude beta Messages API, and can a key like Shift be held down during it?**

The `double_click` tool performs a double left-click at a viewport coordinate or on an element by reference. Its input, `BetaBrowserDoubleClickInput`, has three fields. `target` is a `BetaBrowserClickTarget`, meaning either a coordinate or an element reference. `modifiers` is an optional key chord held for the duration of the action, for example "shift", "ctrl+shift" or "cmd+alt". `tab_id` is optional too, and the active tab is used when it is omitted. This input double-clicks an element on the active tab with Shift held:

```json
{
  "target": { "type": "ref", "ref": "ref_7" },
  "modifiers": "shift"
}
```